The SSE (server-sent events) stream of a Claude Managed Agents session is the channel on which `agent.custom_tool_use` events reach your orchestrator, the process that reads that stream. The orchestrator already holds it open with your Anthropic API key, and it returns `user.custom_tool_result` through `events.send()` under the same key. Handling custom tool calls host-side therefore exposes no public endpoint, and nothing unauthenticated is listening.